**CLAUDE.md and auto memory across the CLI and Claude Desktop**

CLAUDE.md files hold project memory for Claude Code, and both the Claude Code CLI and the Code tab of Claude Desktop use them. Auto memory notes are shared as well by default, provided the work happens in the same repository or folder on the computer. Windows has an exception: notes from a WSL session usually stay separate from notes saved outside WSL.